**Retrying after `Couldn't read the stored credentials for MCP server`**

Once Claude Code's credential store for OAuth MCP sign-ins can be read, retry where you saw this message:

* **`claude -p`**: run the command again.
* **Interactive session**: reconnect the server from `/mcp` if it shows as failed there, then ask Claude to try again.
* **Agent SDK application that keeps running**: call `reconnectMcpServer()` in TypeScript or `ClaudeSDKClient.reconnect_mcp_server()` in Python, or start a new session.